Priya handles the bills at a startup whose developers use Claude Code as API customers through the Claude Console. A friend at another company pointed her to claude.ai/analytics/claude-code, but that address is the dashboard for Claude for Teams and Claude for Enterprise plans.

For API customers on the Claude Console, Claude Code analytics are at platform.claude.com/claude-code. That dashboard offers usage metrics, spend tracking, and team insights. Five roles can open it: Developer, Billing, Admin, Owner, and Primary Owner. Priya holds the Billing role, so she can view it herself without asking an Admin for screenshots, and colleagues with the Developer role can do the same. The spend shown there is an estimate for analytics purposes, and the Cost page has actual costs.